`subTransactionToInvoiceMatchSuggestions` is the TRES GraphQL query that the `tres-invoice-bill-matching` skill (TRES Finance plugin for Claude Code) tries first for inflows. It returns pre-computed, ranked invoice suggestions for the given sub-transactions. The endpoint is invoice-only. Because the schema exposes no backend bill-suggestion query, bills (outflows) go straight to the skill's fallback search.

```graphql
query Suggest($subTxIds: [String]!) {
  subTransactionToInvoiceMatchSuggestions(
    subTransactionId_In: $subTxIds, minScore: 0.3, ordering: "-score", first: 10
  ) {
    results {
      id score confidenceTier
      scoreBreakdown { txHashMatch primaryMatchFactors }
      invoice {
        id invoiceId invoiceNumber customerName origAmount balance dueDate billingStatus
        integration { integratedApp companyName }
      }
    }
  }
}
```